"Our people made the changes. AI did the heavy lifting of figuring out what to change." That is how CEO David Humphreys divided the credit for fixing a polyester mat line plagued by restarts. Staff gave AI engineering drawings, equipment models, years of process data and operating manuals, many written in Italian because the plant's builder was Italian. They stopped chasing single problems and asked which settings were best for the entire line and what they had overlooked. New equipment, automated controls and optimized settings followed, put in place by people at the Columbus, Kansas, plant of TAMKO Building Products.